A logistics analyst's Ruby script sends the list of available tools only with the opening question, and he now needs Claude to check a shipment, read the result, and then look up a carrier in a second step. The Ruby client in the Model Context Protocol (MCP) tutorial "Build an MCP client" (docs version 2026-07-28) routes every request through one helper, `chat(messages, tools)`. It calls the Anthropic Ruby SDK's `messages.create` and includes `tools` each time, so Claude can keep calling tools across turns.

```ruby
ANTHROPIC_MODEL = "claude-haiku-5-5"
MAX_TOKENS = 10000

def chat(messages, tools)
  anthropic_client.messages.create(
    model: ANTHROPIC_MODEL,
    max_tokens: MAX_TOKENS,
    messages: messages,
    tools: tools
  )
end
```

Here `anthropic_client` returns an `Anthropic::Client`. The `max_tokens` value caps thinking plus the reply, and `claude-haiku-5-5` thinks adaptively unless told otherwise, so the limit leaves room for both.